Docs and decks made in Claude can be exported for teammates who don't use Claude. A doc exports to Word, PDF, or Google Docs. A deck exports to PowerPoint, PDF, or Google Slides. PDF is the one format that appears in both lists, as Anthropic gives them in its November 12, 2026 article on Claude Opus 5.5 for knowledge work.